Two placeholders need attention before the Python example below will reach your Claude deployment on Microsoft Foundry. `example-resource` must become your Foundry resource name, and `claude-opus-5-6`, the Claude Opus 5.6 model ID, must become your deployment name if you customized it.

```python
import os
from anthropic import AnthropicFoundry

client = AnthropicFoundry(
    api_key=os.environ.get("ANTHROPIC_FOUNDRY_API_KEY"),
    resource="example-resource",
)

message = client.messages.create(
    model="claude-opus-5-6",
    max_tokens=1024,
    messages=[{"role": "user", "content": "Hello!"}],
)
print(message.content)
```

The API key comes from the environment, the reply is in `message.content`, and the class doing the work is `AnthropicFoundry` from the `anthropic` package.